**Decision Guide: Should You Turn On Usage Analytics for Claude Desktop on 3P?**

Usage analytics is an option for organizations that manage Claude Desktop on third-party (3P) mode from the Enterprise Admin Console, the console Anthropic hosts under **Organization settings** on claude.ai. The questions below help decide whether to enable it.

*Do administrators need per-user figures?* With usage analytics on, the organization's administrators can see, for every user, the number of sessions, the tokens consumed, and the estimated cost. If that per-person view is the goal, this is the feature that supplies it.

*What leaves users' machines?* Each app begins reporting session, token, and estimated-cost counts to Anthropic. Prompts, responses, and file contents are not part of those reports.

*Does anything beyond the desktop app get recorded?* Yes. For as long as usage analytics is on, Anthropic also records settings downloads made by Claude Code outside Claude Desktop. Every such record includes the user's Claude account ID, the time of the download, and the Claude Code version. Organizations whose users run Claude Code separately should factor this in before switching the option on.

*Where is Anthropic's handling of this data described?* The Privacy Policy at https://www.anthropic.com/legal/privacy covers how Anthropic handles data it receives.

Turn usage analytics on when you want per-user session, token, and cost visibility and accept that these counts, plus the Claude Code download records, go to Anthropic.